A hobbyist who hosts game servers wants a chat helper that can answer questions such as "is the disk nearly full?" or "is my Python bot still running?" from the machine's real state.

The Claude bash tool handles system tasks like these. Claude does not execute anything itself. It sends a `tool_use` block with a command, and the host application runs the command and replies with a `tool_result`. Representative commands are:

```bash
df -h && free -m
ps aux | grep python
export PATH=$PATH:/new/path && echo $PATH
```

These check disk and memory resources, look for Python processes, and set up the environment by extending `PATH`. The exported variable survives for later commands because the application keeps a single bash process running across tool calls. The session should run in an isolated environment as the least-privileged user able to do the work, with commands validated against an allowlist.